Amara teaches chemistry and subscribed to Claude Pro on her Android phone through Google Play. Her school has since given her a Claude Team seat on the same email address. She plans to close her own account without bringing anything over, and she's worried about still being billed next month.

Her route is "Start fresh," found from the organization account under Settings > Account > Close your personal account. It closes the personal account permanently and moves nothing. Because Google Play sold the plan, Anthropic asks Google Play to cancel it, and also asks it to refund the unused time.

That is a request to Google Play, so Amara should verify the result. She should open Google Play afterward, look at the subscription, and cancel it there herself if the plan still shows as active.